To tell Anthropic's Compliance API which Claude project to delete, a caller takes the project ID exactly as the list endpoint returns it, a string that looks like `claude_proj_abc123`, and places it at the end of the URL path. That string fills `project_id`, the only path parameter that the Delete project endpoint (`DELETE /v1/compliance/apps/projects/{project_id}`) has.